Nadia is the only privacy lawyer at a mid-sized software company, and this morning she learned that a state has passed a new privacy law. Her general counsel wants to know what, if anything, the company has to change.

The reg-gap-analysis skill in the privacy-legal plugin, part of Anthropic's claude-for-legal GitHub repository, is built for this moment. It diffs a new or changed regulation against the team's current privacy policy and practice, then produces two things: a gap list and a remediation plan with owners and dates. It is meant for when something moves, for example when a state passes a new privacy law, the ICO issues new guidance or the CPPA finalizes regulations.

Like every output of the privacy-legal plugin, what Nadia gets is a draft for attorney review, not a legal conclusion. She reviews, verifies and decides.